Suppose a Claude Enterprise dashboard shows most groups climbing after four weeks while Ops sits flat at about ten percent of members active. Asking the Ops lead reveals that most of the group is field staff who haven't had their team session yet, so they are unaware of Claude or untrained. A team that had access and then stopped returning would be read the opposite way. For the unaware or untrained group, the usual remedy is not a settings change but a targeted session or workshop replay, that is, enablement.